**Recognizing a Claude Tag Bundle credential response**

A JSON body whose `type` is `"bundle_credential"` describes a secret that a Claude Tag Bundle holds for an outside service. An example body, sent with status 200:

```json
{
  "id": "apc_01SvpyRQK3nN6eH9uhRA7n1q",
  "allowed_hosts": ["api.example.com"],
  "auth": {"headers": [{"name": "Authorization"}], "type": "bearer"},
  "bundle_id": "capp_011CZkZjLP1cWxj5EtMmdgbq",
  "created_at": "2026-12-09T18:00:00Z",
  "display_name": "Internal billing API",
  "last_used_at": null,
  "path_prefixes": ["/api/v1/"],
  "read_only": false,
  "type": "bundle_credential",
  "updated_at": "2026-12-09T18:00:00Z"
}
```

This is a `BetaClaudeTagBundleCredential` object, the success response of the Claude API's beta Get Bundle Credential endpoint.